A ski resort's operations dashboard crashes whenever a manager cancels a lift-staffing job early. The stack trace shows a lookup with a blank key in the code that times each automated review.

The dashboard runs outcomes in Claude Managed Agents (beta), where a grader evaluates the agent's work against a rubric. Its code assumes that every `span.outcome_evaluation_end` event follows a `span.outcome_evaluation_start` event. Interrupts break that assumption. An end event with `result` set to `interrupted` is emitted whenever the session is interrupted while an outcome is active, including before any evaluation has begun. If no `outcome_evaluation_start` fired first, the end event's `outcome_evaluation_start_id` is an empty string instead of an ID like `sevt_01def...`.

The fix is to test that field before the lookup. When it is empty, the dashboard records a cancellation and skips the timing.